When a newer Claude model appears, the lead of an accessibility-repair tool for websites looks at the token prices and wonders whether switching would raise her bill. That comparison uses the wrong unit.

On Claude Platform, compare models on cost per completed task, not per token. For this tool, the figure is total spend divided by the number of pages actually fixed.

A newer model version can raise or lower that figure, so the upgrade has to be tested on the tool's own tasks before the switch. She runs one set of broken pages through both the current and the newer model, counts the solved ones, and divides. In Anthropic's coding tests, most upgrades cost less per solved task, but those results are internal and directional, not guarantees.